A museum's digital-archive team has Claude draft shell one-liners in chat, and a curator copies each one into a terminal by hand. The developer wants Claude to hand those commands to the program directly. Claude Platform covers this with the bash tool, an Anthropic-provided tool that is switched on through the `tools` list of a Messages API request. Its current version is `bash_20250124`, which needs no beta header. With the Python SDK and `claude-opus-5-6`:

```python
client = anthropic.Anthropic()

response = client.messages.create(
    model="claude-opus-5-6",
    max_tokens=1024,
    tools=[{"type": "bash_20250124", "name": "bash"}],
    messages=[
        {"role": "user", "content": "Count the TIFF scans in the current directory."}
    ],
)
```

Adding that entry lets Claude request commands. It does not give Claude a machine: the archive's own application still executes each requested command and reports the output back.